**Q: I keep adding "don't" rules to reshape how my Claude Opus 5 agent reports progress (don't be vague, don't ramble), and the style barely moves. What works better?**

Show it the style you want. With Claude Opus 5, positive examples of a communication style tend to be more effective than instructions about what not to do. Describe explicitly what a progress update should look like, then provide examples:

```text
After each step, give an update that names what you finished and what comes next.
Example: "Updated the parser and its tests pass. Next I'm changing the export module."
```

This approach serves for changing the style of the narration and for increasing it. It is the same lever used to reduce narration, applied in the other direction.